**"Skipping the sign-offs" as an eval failure mode**

"Skipping the sign-offs" names a common mistake in building an eval, meaning a set of test inputs, a runner and a grader, for an application powered by Claude. The builder writes the test cases and the rubric alone and never shows them to the person who will depend on the scores. Two approvals go missing: one on the input examples and one on the grading method. Even when the cases read plausibly and the rubric looks sensible, the resulting eval is one that nobody trusts.